**Q: Total beginner here. Do I have to hook up my company's data before I can even try Atlan's Analytics Agent plugin?**

You don't. Atlan's Analytics Agent plugin in the Claude marketplace includes a skill named `analytics-demo`, which guides you through a demo using sample data, metrics and dashboards. Atlan lists three situations for it. The first is when someone wants to try or learn Analytics Agent, which is your case. The second is resuming a demo that was already under way. The third is recovering a paused sample after a setup error. The plugin as a whole builds an agent that answers data questions, and Atlan says it works on either a demo or your own data.